The MeetGeek MCP Server is designed for self-hosting and secure operation, and it runs with a MeetGeek API key supplied by the user. Its listing in the Claude marketplace presents it as "a reliable way" to embed the meeting intelligence of MeetGeek, an AI-powered meeting assistant, into three kinds of destination: enterprise systems, automation pipelines and AI-driven products.